**When my MCP server finishes an operation successfully, can I put whatever I like in the reply?**

Almost. Under Model Context Protocol (MCP) specification version 2026-07-28, a successful operation is answered with a result response, which has this shape:

```typescript
{
  jsonrpc: "2.0";
  id: string | number;
  result: {
    resultType: string;
    [key: string]: unknown;
  };
}
```

The response MUST repeat the ID of the request it answers and MUST contain a `result` field. The `result` MAY follow any JSON object structure, with one requirement: it MUST include `resultType`, a string that states which type of result this is. For a request that completed successfully and returns its final content, that value is `"complete"`.